**Only 20 External Storage entries come back per call. Can I raise that?**

Yes. Twenty is the default page size of the Claude API's List External Storage endpoint (`GET /v1/organizations/external_storage`, in beta). The optional `limit` query parameter sets the number of results per page and accepts values from 1 to 1000.

```bash
curl "https://api.anthropic.com/v1/organizations/external_storage?limit=1000" \
    -H 'anthropic-version: 2026-10-21' \
    -H 'anthropic-beta: efs-2026-10-01' \
    -H "Authorization: Bearer $ANTHROPIC_API_KEY"
```

If more results remain after a page, the response's `next_page` field holds a cursor. Pass it as the `page` query parameter to fetch the following page.